**Managed settings file for a locked-down Claude apps gateway fleet**

The Claude Code managed settings file below points clients at a Claude apps gateway, opts in to parent settings (settings passed by the app that launches Claude Code), and sets the five `allowManaged*Only` locks beside their allowlists. Three locks are top-level keys, while the other two sit under `sandbox.network` and `sandbox.filesystem`.

```json
{
  "forceLoginMethod": "gateway",
  "forceLoginGatewayUrl": "https://claude-gateway.internal.example.com",
  "parentSettingsBehavior": "merge",
  "allowManagedPermissionRulesOnly": true,
  "allowManagedMcpServersOnly": true,
  "allowManagedHooksOnly": true,
  "allowedMcpServers": [{ "serverUrl": "https://mcp.internal.example.com/*" }],
  "sandbox": {
    "network": {
      "allowManagedDomainsOnly": true,
      "allowedDomains": ["github.com", "*.npmjs.org"]
    },
    "filesystem": {
      "allowManagedReadPathsOnly": true,
      "denyRead": ["~/"],
      "allowRead": ["~/projects"]
    }
  }
}
```